An operations engineer asks his Go incident bot to summarize its history near the end of a run. The run finishes without a summary, and a warning shows up on stderr.

In the Anthropic Go SDK's tool runner, `CompactBeforeNextTurn()` (with the `compact-2026-09-04` beta) only schedules compaction, the replacement of the history with a summary. A pending compaction can be skipped:

- The run ends on a turn that was cut short with tool calls that never ran, for example on `max_tokens`. The runner prints a warning to stderr.
- With the resumption beta, the same happens for a turn whose last complete block is thinking or a server tool's call or result.
- The run stops at `MaxIterations`, the limit on API calls.
- The caller stops iterating.

His final turn stopped on `max_tokens` with unexecuted tool calls, which explains the warning.